**Timeline: from manual mornings to a managed agent fleet**

These stages come from "How an Anthropic BDR in Japan runs his day with Claude Managed Agents," by Shahboz Ibragimov, a business development representative on Anthropic's Japan team.

**Until earlier in 2026.** Most of his workflows were manual. Lead routing, qualification and emails in Japanese or English filled a couple of hours each morning, and his CRM updates were often a day or more behind.

**First workflow.** He handed Claude one piece of work at a time, corrected what it got wrong and saved the corrections. Over time this grew into a handful of agents, each covering a different routine.

**Hesitation.** As a sales rep reading docs about schedules, tools and credential vaults, he took Claude Managed Agents (beta) to be a product for developers. He tried it anyway, since his agents already existed and only had to be moved.

**The move.** Developer skills turned out to be unnecessary. He explained each agent's job in plain language, Claude produced a few short setup scripts, and he ran them in his laptop's terminal, with no infrastructure to look after since then. People with no agents yet can use the Console's quickstart, which has ready-made agent templates.

**Running on Managed Agents.** All of his agents read and write one memory store. They note each difference between their drafts and the emails he sent, and they keep new information from internal docs and official websites. He wrote that a phrasing fixed once in the drafts of Henji, his reply agent, is a mistake that the agents Sabaki and Nokori stop making.

**October 16, 2026.** Anthropic published the article, covering how he clears his inbound queue and drafts bilingual customer emails with Claude Managed Agents and Claude Tag. By then his agents prepared most of that work before his day started, and he reviewed it.